Upgrading through recent Sonnet versions shrinks the overhead that the Claude API adds to requests with at least one tool. Under a `tool_choice` of `auto` or `none`, it falls from 497 tokens on Claude Sonnet 4.6 to 354 on Claude Sonnet 5, 286 on Claude Sonnet 5.5 and 285 on Claude Sonnet 5.6. Under `any` or `tool`, it falls from 589 on Claude Sonnet 4.6 to 474 on Claude Sonnet 5; Claude Sonnet 5.5 and Claude Sonnet 5.6 have no listed figure there. This overhead is the tool use system prompt.